# Absence and deletion in the Claude Compliance API

Deletion through Anthropic's Compliance API cannot be undone. That permanence gives a 404 its ordinary meaning. When the error message names a resource or a resource type, the ID in the path either never existed or has been deleted, and for an ID that worked before, deletion is the usual explanation. Three things can remove content: a Compliance API delete call, a retention policy, or, for files and artifacts, a user who deleted the related chat in claude.ai.

The inference from "404" to "gone" fails in four situations:

1. The message is only `Not found`.
2. The message is `Local sessions are not available.`
3. The request went to the messages endpoint of a remote (cloud) session whose state is `pending`.
4. The file or project belongs to the new projects experience.

The first situation concerns the request itself. A bare `Not found` normally says that the call did not authenticate or that the path does not exist. It can come from a list endpoint, where no resource ID is involved at all, so it carries no information about deletion. The Security posture endpoint is an exception: a bare `Not found` there has its own set of causes and does not signal failed authentication.

The fourth situation concerns coverage. Some projects in the new projects experience are simply not returned by the Compliance API. A client that receives a 404 for one of them has learned that this request found nothing, which falls short of proof that the project or its files were removed.